**Question:** Our settings screen should show a "Claude account linked" badge. How does the server find out, without anyone opening the Console? This is Claude Platform OAuth linked billing (beta).

**Answer:** Fetch the customer's user profile, the record in your organization that you created to link them, and scope the lookup to your app. Send this to `api.anthropic.com`:

```
GET /v1/user_profiles/{id}?oauth_app_id=<client ID>
anthropic-beta: user-profiles-search-2026-08-30
```

Here `{id}` is the user profile ID (`uprof_…`) and `oauth_app_id` carries your app's client ID. Authenticate as your app's operator service account. In the response, read `connection_status.type`: the value `connected` means a connection to your app is active, which is the case your badge wants. The other values are `disconnected` and `not_connected`.